**Question:** I've filled in my Python MCP client for the example project in the Claude Academy course on Claude with Google Cloud's Vertex AI. What do I run, and what should I see if it works?

**Answer:** Make the testing harness in `mcp_client.py` call `list_tools()` and print the result:

```python
async with MCPClient(
    command="uv", args=["run", "mcp_server.py"]
) as client:
    result = await client.list_tools()
    print(result)
```

Then run `uv run mcp_client.py`. `MCPClient` is the project's custom class for connecting to the Model Context Protocol (MCP) server. The output should be a list of the server's available tools, with their descriptions and input schemas. In this example project, expect tools like `read_doc_contents` and `edit_document`, which are defined in the project's own server.